**Q: I'm new to the Amazon Redshift Data API. I listed my statements and the one that is still running didn't show up. How do I see it, and can I search by name?**

`ListStatements` returns only finished statements when you omit `Status`. According to the `redshift-api` skill reference in Anthropic's claude-tag-plugins repository, `Status` accepts `SUBMITTED`, `PICKED`, `STARTED`, `FINISHED`, `FAILED`, `ABORTED` or `ALL`, so pass `STARTED` for running statements or `ALL` for everything.

For names, `StatementName` matches by prefix, and the match is case-sensitive. `MaxResults` ranges from 0 to 100, and `NextToken` pages through the rest.

```json
{"StatementName": "prefix", "Status": "ALL", "MaxResults": 50, "NextToken": "..."}
```